**`AgentExecutor` in the Claude Cookbook LangChain tutorial**

`AgentExecutor`, imported from `langchain.agents`, is the object that receives the finished XML agent in the Claude Cookbook's Python tutorial "Claude RAG agents with LangChain v1" (March 14, 2024, langchain 0.1.11). It is given `agent`, the initialized agent object, together with `tools`, the original list of tools, and `verbose` is set to `True`:

```python
from langchain.agents import AgentExecutor

agent_executor = AgentExecutor(agent=agent, tools=tools, verbose=True)
```